Same-model pairing in the Claude API's advisor tool (beta) means that one model ID fills both roles: the executor that works through the task and the advisor that it consults. The compatibility lists permit this for every executor except Claude Haiku 4.5. A Claude Sonnet 5.6 executor, for example, accepts this Python tool definition for the Messages API:

```python
tools = [
    {
        "type": "advisor_20260301",
        "name": "advisor",
        "model": "claude-sonnet-5-6",
    }
]
```

Likewise, `claude-opus-4-6` is a supported advisor for a Claude Opus 4.6 executor.